**An aging request that always fits**

"The twenty largest balances at least one day overdue" is the request shape recommended for a QuickBooks aging report, because it is useful and always fits. Three controls shrink such a call: capping results at the top N balances, setting a minimum number of days overdue so the current bucket disappears, and setting a minimum dollar amount so small balances fall away. An owner who truly needs each line gets the detail report customer by customer, not in one whole-book request. This guidance belongs to the report-builder skill of Anthropic's small-business plugin.